**How much of an agent can one Managed Agents session customize? And do I have to copy over everything I want left alone?**

Five fields are open to a per-session change in Claude Managed Agents (beta): `model`, `system` (the system prompt), `tools`, `mcp_servers` and `skills`. You put them in an `agent` object whose `type` is `agent_with_overrides` when you create the session.

Copying the rest is unnecessary. Whichever of the five you leave out comes from the agent version that the session references. An object carrying only a new `system`, for example, still runs with that version's model, tools, MCP servers and skills. Inheritance works per field, so a field that you do include replaces the agent's value for that field entirely.